**Looking up roles, permissions, and audit log types for Anthropic-operated Claude on Google Cloud**

An administrator granting a teammate a role such as `roles/claude.user` may need details on the available roles, the permissions, or the audit log types. For requests that go to `claude.googleapis.com`, where Anthropic runs the Claude API, all three topics are documented together in one reference. Its title is "IAM permissions for Claude Models on Google Cloud (Anthropic managed)". The reference is specific to that offering, since each of the two Google Cloud offerings for Claude grants access through its own IAM roles.